Deciding whether a newly arrived non-disclosure agreement needs standard approval, counsel review or full legal review is a routing question, and Anthropic's anthropics/knowledge-work-plugins repository on GitHub has a skill for answering it quickly. The three outcomes carry color labels, in that order: GREEN, YELLOW and RED. This skill is called triage-nda, it ships in the repository's Legal plugin, and a user starts it with the `/triage-nda` command, supplying either an NDA file or the NDA's text as the argument.